**Q: I'm new to the claude-for-legal law-student plugin. When I ask for bar questions, how does it know which state I'm testing in and what I'm bad at?**

The `bar-prep-questions` skill in Anthropic's law-student plugin tells Claude to load the student's practice profile first. That file supplies the bar jurisdiction, exam format, weak subjects and prep course. Claude is also told to load a study plan file from the same folder, if one exists, which shows the subject scheduled for today and the subtopics that are still weak. The two paths are:

```
~/.claude/plugins/config/claude-for-legal/law-student/CLAUDE.md
~/.claude/plugins/config/claude-for-legal/law-student/study-plan.yaml
```

`CLAUDE.md` is the practice profile, and `study-plan.yaml` is the study plan.